**`caller.tool_id` in programmatic tool calling**

`caller.tool_id` is found on programmatic `tool_use` blocks in Claude API responses, the blocks produced when Claude's code calls one of your tools from a code execution container (version `code_execution_20260120` or later). It holds the `id` of the code execution `server_tool_use` block that made the call. A client can use it to match each call to the run that produced it. The caller below refers to the `server_tool_use` block whose `id` is `srvtoolu_abc123`:

```json
"caller": {
  "type": "code_execution_20260120",
  "tool_id": "srvtoolu_abc123"
}
```